**Any Claude user** is the **Who can link** value that an OAuth app usually needs before you request review of sign-up from your connector (Signing in with Claude beta). The app should also be **Active** and have no other review open, and an earlier connector request counts as one. Publish a **Testing** app for review; open an app limited to your organization to other people. Show the Claude sign-in button to everyone too, because people who sign up through the **Continue with Claude** dialog box need it to sign in again.